Access comes from connectors, and definitions come from catalogs and semantic layers: this is how one Claude marketplace listing divides the work of answering questions about enterprise data. A third role remains, which is applying both access and definitions at runtime. The listing, which belongs to the WisdomAI plugin, assigns that third role to the WisdomAI harness.